**Retention period for Claude Tag sessions**, an Enterprise plan setting, can begin deleting once the organization sets it to 30 days or more. It can delete sessions that have been inactive for longer than the period, along with their transcripts, although some sessions are kept longer. Archived sessions are included, as are sessions that use a member's personal connectors and sessions that other deleting actions leave in place. The setting doesn't delete chats, projects, other sessions, memory, or the artifacts a session published.